**Limits of Claude Tag channel removal**

Removing a channel from Claude Tag isn't guaranteed to erase everything connected to that Slack channel. Data that can remain includes some sessions that were restarted or expired, with their transcripts; artifacts that a person now owns or that were published before the channel got its current ID; and workspace notes that Claude saved from the channel. Files on self-hosted runners can stay too, as can the memory and other data of a channel shared across an Enterprise Grid. The Claude Tag API is in beta, for Claude Enterprise organizations only.